A nested `claude` picks its own destination for requests on a computer that follows the Enterprise Admin Console. When a program such as a hook, MCP server, or credential helper launches `claude` with `--bare`, or points it at a different configuration directory, requests go to an address from the managed settings, the project's settings, or the developer, falling back to the Anthropic API or the cloud provider's default address. An admin who wants Claude Code to refuse that launch uses `enforceAnthropicSignIn`.